Three turns into a chat, a music mastering app decides that Claude should be able to wait for a slow track analysis. The developer tries to attach the wait tool to the next request on the message thread and finds no place for it.

A message thread in the Claude Messages API starts with a create request, and each later request is a continue request. A continue request can't send `tools`. The wait tool, which belongs to async tools, must therefore be declared on the create request.

For the chat already under way, the remedy is to replay the conversation in a new create request that declares the wait tool. That changes `tools`, so on some models the replay leaves out `thinking` blocks. The change also invalidates the prompt cache. For new chats, the app declares the wait tool on every create request where an analysis might run.